**Q: When I update a profile's Google data controls through the Claude API, I assume I have to resend the whole configuration or it gets wiped?**

No. The beta endpoint Update Google-Managed Data Controls (`POST /v1/user_profiles/{user_profile_id}/providers/google/data_controls`) applies a partial update, so any control or region missing from your request stays as it is. The body accepts `cmek`, the customer-managed encryption key control, and `storage`, the customer-owned storage control. Send either one or both. This body sets the US key and leaves the storage control and the keys of other regions untouched:

```json
{"cmek": {"type": "enabled", "external_key_ids": {"us": "ekey_01SDCCSbTxrXDpWc1phhtcfK"}}}
```